**Tagging, clarity and conspicuousness for a given channel**

How must influencer content be tagged, and how clear and conspicuous does the disclosure need to be? The product-legal plugin in Anthropic's claude-for-legal repository gives no fixed answer. It has Claude research the requirements that currently apply to the channel where the content runs and the audience it reaches. The skill carrying this instruction is marketing-claims-review, which reviews marketing copy for claims needing substantiation, reframing or cutting.